Priya handles trademarks and nothing else at a small firm, and she worries that setting up a new legal assistant will mean sitting through questions about patent filings she never makes. The ip-legal plugin in Anthropic's claude-for-legal GitHub repository deals with this early. Its cold-start-interview skill, the onboarding interview that writes a user's practice profile, tells Claude to ask which IP subject matters the user works in right after the question about their role and before anything else.

The order matters because this practice-mix answer branches the rest of the interview. A trademark-only practice like Priya's is not asked about patent filing strategy. An IP generalist gets the full interview, while a specialist gets a 3-minute one.